**Counting keys in a log entry: 11 or 12?**

Canonical JSON with 12 top-level keys can only belong to version `0x02` of the two leaf schemas in Anthropic's beta Access Transparency transparency log, where a leaf is the entry for one event. Eleven keys are required and shared with version `0x01`, which permits nothing optional. The extra key falls between `type` and `workspace_id` in sorted order and identifies the user profile that the accessed or preserved data was created under. That key is `user_profile_id`. Because it is optional, a `0x02` leaf without it has 11 keys too.